`code_execution_20260120` is the `type` value that declares the Claude API's code execution tool, the server-side tool with which Claude runs code in a sandboxed container. The entry goes in the request's `tools` array, uses the name `code_execution`, and requires no schema:

```json
{
  "type": "code_execution_20260120",
  "name": "code_execution"
}
```

Those two fields are the whole declaration.